No wrapper object sits between an adaptive thinking config and a Claude API request in Java. Adaptive thinking, where Claude picks the timing and amount of its thinking, is recommended for Claude 4.6+ models, and the config can be built once and handed straight to the request builder. Manual union wrapping is not needed because `MessageCreateParams.Builder` offers a direct `.thinking(ThinkingConfigAdaptive)` overload. The class lives in the `com.anthropic.models.messages` package.

```java
ThinkingConfigAdaptive adaptive = ThinkingConfigAdaptive.builder().build();

// then, on MessageCreateParams.builder():
.thinking(adaptive)
```